**Q: I've run payroll for years and I'm in a hurry. Can I tell Claude to skip the approval step in payroll-prep?**

You can ask, but the gate stays. Under the payroll-prep skill in Anthropic's small-business plugin, nothing is staged until the owner explicitly approves the run. Before asking, Claude states the number of people, total hours, total gross, total cash leaving the account, the pay date, and how many flags you chose to leave open. If you want to skip this, the skill has Claude tell you once, without lecturing, that the gate remains because a wrong run cannot be taken back after direct deposit lands.